The `ui.render` stub in a Claude Code mod test decides what `next(e)` gives back to the mod's `ui.render` hook. It stands for what Claude Code would draw and returns an element as plain data:

```typescript
on('ui.render', () => ({ type: 'Text', props: {}, children: ['drawn by Claude Code'] }))
```

If the hook returned `next(e)` and the drawing site can draw that element, `ui.find({ type: 'Text' })` returns it. The site called the band has an extra rule on v2.1.323 or later: give `on` the mod's name as its second argument, like `{ plugin: 'my-mod' }`, or the stub won't answer the mod's `next(e)`.